The ZipRecruiter plugin's listing in the Claude marketplace gives three example prompts. The first is "Find part time warehouse jobs near me". The second is "Find remote customer service jobs that pay at least $20 an hour". The third is "Apply to the second job". Two of the examples are job searches, and the last one asks Claude to start an application.